# How to Move a Federation Rule to a Different Issuer

An `anthropic_federation_rule` in the Anthropic Terraform provider (public beta) binds an external OIDC identity to Anthropic. Its `issuer_id` argument is the tagged ID of the federation issuer, and it cannot be updated in place. A new value makes Terraform replace the resource, which means destroying and re-creating it.

Replacement runs into a guard. The `deletion_protection` argument defaults to `true`, and while it is on, Terraform refuses to destroy or replace the rule. Either operation archives the rule. The change therefore takes two applies.

1. Add this line to the resource, leaving `issuer_id` untouched:

   ```terraform
   deletion_protection = false
   ```

2. Apply that change first.
3. Edit `issuer_id` to the tagged ID of the new issuer.
4. Apply again. Terraform replaces the resource, and the old rule is archived.

Destroying a rule outright follows the same order: set `deletion_protection` to `false`, apply, and then destroy.

## What archiving means

A rule whose read-only `archived_at` attribute is set is archived and rejects token exchange, so it mints no further tokens. The attribute `archived_by_actor_id` holds the tagged ID, beginning with `user_` or `svac_`, of the actor that archived it.

Other read-only attributes help with inspecting the rule after the move. `id` is the rule's tagged ID, and `issuer_name` gives the issuer's display name at read time. `created_at` and `updated_at` record timing, while `created_by_actor_id` and `updated_by_actor_id` record who acted, using the same `user_`/`svac_` tags. `workspace_ids` lists the workspaces for which the rule is enabled.